Which Console option fits a SPIRE workload that needs the Claude API? Such a workload depends on a federation issuer, a service account and a federation rule, and one wizard creates all three. The values typed into it match those you would send to the Admin API. To reach it, open `platform.claude.com/keys/workload-identity` in the Claude Console, which is the Workload identity page, and click **Connect workload**. The option to select for SPIFFE and SPIRE workloads is **Custom OIDC**.